A non-lawyer who has not taken a worker classification to an attorney is given something to bring to one. Seven items make up this brief: the arrangement's work, control, economics and structure as described; the jurisdiction and tests applied; results for each test with cites and currency; the 🔴 / 🟡 / ✅ gap analysis with its weak prongs called out; open questions; what could go wrong; and what to ask the attorney. Claude is told to provide it by the `worker-classification` skill, which lives in the employment-legal plugin of Anthropic's claude-for-legal GitHub repository.